A circuit breaker guards Inference hooks, the Claude Enterprise-only feature in which Anthropic asks your AI security server to allow or deny governed requests. It trips on sustained webhook failures, such as timeouts or non-200 responses, that are attributable to your server. Tripping stops enforcement: Anthropic no longer contacts the server for verdicts, and every request is treated according to the organization's failure handling setting, which either blocks it or lets it through without inspection.